**Q: I saw a Code with Claude session called "How we Claude Code." Am I right that it's about Anthropic's own engineers and their everyday use of the tool, or is it about customers?**

You have it right: the "we" in the title is Anthropic. The description for "How we Claude Code," a session listed on Anthropic's Code with Claude pages, opens with this promise: "See how Anthropic engineers actually use Claude Code day to day." The subject is Anthropic's internal, routine practice with Claude Code. To make that practice concrete, the description says that participants set up a real repository the way Anthropic does internally and then compare results on a task before and after the tuning.